`ZOOM_APP_URL` is the `.env` key for the URL that the Zoom client loads for a Zoom App. In the Zoom Apps SDK environment variables reference of the partner-built Zoom plugin (Anthropic's knowledge-work-plugins repository), its "Required" status is "Usually" rather than "Yes". The value is found at Zoom Marketplace -> your Zoom App -> Basic Information, as the Development URL / Home URL.